**Q: Options for adding or deleting a telemetry destination, now that Console API keys can't?**

There are three, according to Anthropic's Claude changelog entry of December 16, 2026. The first is to use OpenTelemetry settings in the Console. The second is to sign in to the ant CLI, a command-line tool, as an admin, by running `ant auth login --admin --profile otel-setup`. The third is to use a service account's `org:admin` token. These routes cover adding, changing and deleting a telemetry destination. API keys, including Admin API keys, remain able to view and test destinations but cannot modify them.